**Telling a purchase click from a harmless one on a desktop**

A purchase or a sent message arrives as an ordinary `left_click`, `type` or `key` call, and the tool name plus its input won't reveal what a click at a given point triggers. An approval function can't look at the display to find out. That limit applies to the `confirm` callable on the computer toolset, in beta in the Claude Python and TypeScript SDKs, which gets the tool and input for each call but never the screen.